"Accessing Claude with the API" is the opening module of the Claude Academy course "Claude with Google Cloud's Vertex AI." Its lessons are Accessing the API, Vertex AI Setup, Making a request, Multi-turn conversations, System prompts, Temperature, Response streaming, Controlling model output and Structured data. The module finishes with a quiz on accessing Claude with the API.